A farm-advice texting service appends Claude usage to a ledger file, earliest day at the top, with models listed under each date. Splitting by day alone returned rows sorted by size, with dates scattered.

The Usage and Cost Analytics API needs two settings for a time series: `time_bucket_width`, which divides the range into UTC buckets, and `order_by=time`. With both, rows arrive bucket by bucket. The newest bucket leads by default, and `order=asc` starts from the oldest. Inside any one bucket, the largest rows come first.

```text
GET /v1/organizations/analytics/usage?starting_at=2026-09-01T00:00:00Z&ending_at=2026-09-15T00:00:00Z&time_bucket_width=1d&order_by=time&order=asc&group_by[]=model
```

The result runs forward from September 1, with the heaviest model at the head of each day. Days without usage have no rows. The API is in beta, so the request includes `anthropic-beta: analytics-usage-cost-2026-08-24` and an `anthropic-version` header.